Seven steps separate a request for outreach from an enrolled contact, and three of them are conditional. Step 1 is the target lookup. Step 2, web search for outside hooks, applies if Common Room's signals are thin, and step 3, reading Spark research, applies if it is available. Steps 4 through 6 pick the best hooks, write all three message formats and annotate the choices. Enrollment, step 7, waits until the seller wants to send. This is the process defined by compose-outreach, a skill in the partner-built Common Room plugin for Claude.